Elif is a data analyst who would like Claude Code to follow slightly older releases, but she doesn't want to edit a JSON file by hand.

She can make the change from inside Claude Code. Opening `/config` and picking stable under **Auto-update channel** makes Claude Code write `"stable"` to the `autoUpdatesChannel` key in her user settings, `~/.claude/settings.json`. Stable is typically about one week old and skips releases with major regressions. If she later switches back to latest in the same place, Claude Code removes the key, and an unset key means updates follow `"latest"`.

The install command offers another route, since each form saves the channel it names:

```bash
claude install stable
claude install latest
```

None of this applies to a Homebrew install, which ignores `autoUpdatesChannel`.